**At checkout, our Claude Fable 5.2 agent has to call `verify_order`. Should I rewrite the system prompt for that turn?**

Leave the original `system` prompt alone, since changing it mid-conversation invalidates earlier thinking blocks. Append a mid-conversation system message (a `role: "system"` message) after the latest `user` turn instead. In it, name the tool, say the call is required for this turn, and tell Claude to open its response with it:

```text
Calling verify_order is required for this turn. Open your response with that call.
```

Because earlier turns stay unchanged, their prompt cache hits and thinking blocks stay valid. This replaces forced `tool_choice`, which returns a 400 error on Claude Fable 5.2. Confirm first that mid-conversation system messages are available on your platform.